**Q: Half of my Agent Skill's eval checks pass whether or not the skill is loaded. That still counts in the skill's favor, right?**

No. When you evaluate an Agent Skill, each test case runs twice, once with the skill and once without it. An assertion is a verifiable pass/fail statement about the output. If an assertion always passes in both configurations, the model already handles that requirement unaided, so the check says nothing about your skill. Keeping it makes the with-skill pass rate look higher without reflecting what the skill actually contributes. After you compute your benchmark statistics, go through the results assertion by assertion, find the ones that pass on both sides every time, and either remove them or replace them.